A comprehensive synthesis in `files/reports/` is the end product that the research agent in Anthropic's claude-agent-sdk-demos repository asks for. To produce it, Claude is instructed to spawn the report-writer subagent automatically, with one condition on timing: all research must be complete first. That instruction is the Synthesis step, which closes the five-step strategy of the demo's `/research` slash command.